**More than single messages: data Anthropic may use from consumer Claude**

Custom styles, conversation preferences, any content in a conversation, and data collected during use of Claude for Chrome can all be used by Anthropic for improving its models, together with the whole related conversation rather than one message. This applies to Claude Free, Pro and Max accounts, including their Claude Code use, when the user has allowed it, has otherwise explicitly opted in, or has conversations flagged for safety review. Anthropic groups these items as chat and coding session data.